The Cresta team's best practices, published in Anthropic's October 5, 2026 article on Conductor, number four. Conductor is Cresta's agent builder, built on the Claude Agent SDK. The first practice is to dogfood your products, meaning to use them internally first. The second is to focus on your unique advantages. The third is to decide what parts of your agent need to be deterministic, and the fourth is to recognize that getting to production is the easy part.